**The request succeeded, so where is the spreadsheet?**

A Claude Messages API call using the Excel Agent Skill has returned, and the developer now wants the spreadsheet itself. It was written inside the code execution container, where Claude ran the Skill's code. What the response offers is a reference to that file, and the reference carries a file ID. The application reads this ID out of the response and uses it to fetch the spreadsheet. The same holds for presentations, Word documents and PDFs made by Skills, and the download goes through the Files API.